**Q: Payroll in the Intuit QuickBooks Plugin for Claude is strictly look-but-don't-touch, isn't it?**

Not entirely. The plugin's Claude marketplace listing does describe "fast read-only answers on payroll and QuickBooks Capital," and you can look up payroll details that way. The same listing also names two payroll changes you can make when you need to: adding an employee and setting base pay. For QuickBooks Capital, the Intuit QuickBooks Plugin for Claude lets you check your QuickBooks Capital loans and view peer lending benchmarks. So payroll includes lookups plus those two actions, while the QuickBooks Capital features listed are checks.